Claude subscription plans such as Pro, Max, Team and Enterprise send Claude Code usage to a different place than a Claude Console organization does. Once a developer signs in to Claude Code with one of these plans, the sessions, commits and tokens that follow are attributed to that person's claude.ai organization. The Claude Code Analytics API, the Admin API endpoint for daily Claude Code metrics, doesn't return any of that activity.